When a shipped launch goes well or badly enough that a company's risk calibration table should change, the edit falls to a person, who updates `~/.claude/plugins/config/claude-for-legal/product-legal/CLAUDE.md`. That table sets which findings block a launch and which are merely FYI. Claude does not revise it after the fact, since retroactive calibration is listed as outside the role of `launch-review`, a skill in the product-legal plugin of Anthropic's claude-for-legal GitHub repository.